**Q: Do MCP tools still work in a Claude Desktop SSH session while my laptop is asleep?**

Not those from an MCP server that runs on your device. The Claude Code engine keeps working on the SSH host during a disconnect, but a call to a tool from a device-side MCP server needs an answer from Claude Desktop. While the app is disconnected, that call fails after about 30 seconds.

This includes managed MCP servers, the ones in your organization's managed configuration. If the task depends on one of these tools, keep the device awake and connected for as long as Claude needs it.